**Q: How is Claude supposed to decide whether to write, flag or skip a question in `/law-student:bar-prep-questions`?**

The bar-prep-questions skill in the law-student plugin of Anthropic's claude-for-legal repository sets three confidence levels:

- **Confident:** The rule is black-letter in the subject, so Claude writes the question normally.
- **Uncertain:** The rule varies by jurisdiction, is a minority rule, or may not be exactly right. Claude flags it inline with `[UNCERTAIN: specific reason]` and tells the student to verify against prep course materials before relying on the question.
- **Don't know:** Claude does not invent a question. It says, "I don't have a reliable rule for this area; skip or use your prep course."